TrendAI integrates with the Claude Compliance API, which lets security platforms read Claude activity data. The integration automatically collects and monitors Claude chat activity across an organization and scans it for prompt injection, harmful content, and sensitive-data leakage. Findings are correlated with broader security signals through SIEM and XDR, supporting investigation and audit-ready compliance and governance. Chat content is available through the Compliance API for Claude Enterprise but not for Claude Platform.